Viktor routed his team's Claude Code traffic through an internal gateway, yet his dashboard still labels many sessions as going to the Anthropic API. He suspects that the rollout failed.

The label alone doesn't prove that. Claude Code's OpenTelemetry attribute `anthropic.provider` (v2.1.317 or later, included when available) names the API provider, with values such as `firstParty` for the Anthropic API, `bedrock`, `vertex`, `foundry`, or `gateway` for a Claude apps gateway. Sessions on a Claude apps gateway, or on another gateway at `ANTHROPIC_BASE_URL`, can report `firstParty` instead.

Viktor should check `anthropic.custom_base_url`, which has the same version requirement. It is `true` when a Claude apps gateway, `ANTHROPIC_BASE_URL` or a provider's base URL variable sends requests somewhere other than the provider's own service, and `false` otherwise. His rerouted sessions show `true` even where the provider reads `firstParty`.